**What does a Claude Managed Agents agent look like in Terraform?**

*Do the model, the prompt and the tools each need their own resource?*

One resource holds all three. In the Anthropic Terraform provider (beta), `anthropic_beta_agent` bundles a model, a system prompt, and tools:

```hcl
resource "anthropic_beta_agent" "assistant" {
  name = "quickstart-assistant"

  model = {
    id = "claude-opus-5-6"
  }

  system = "You are a concise, careful assistant."

  tools = [
    {
      agent_toolset_20260401 = {
        configs = [
          { web_search = { enabled = false } },
          { web_fetch = { enabled = false } },
        ]
      }
    },
  ]
}
```

The `model` argument is an object with an `id`, `system` carries the system prompt, and `tools` is a list. This list contains `agent_toolset_20260401`, the built-in toolset, with web search and web fetch switched off. The organization must have access to Claude Managed Agents.